A product-catalog company shares one request builder across live calls, overnight bulk jobs and size estimates. After someone adds backup models for declined requests, the bulk jobs and estimates stop being accepted, and the live client raises an error.

The new `fallbacks` field belongs to server-side fallback, a Claude API beta (header `server-side-fallback-2026-07-01`), and three features don't combine with it. Batch processing doesn't accept the field, so the builder must omit it there. Token counting doesn't accept it either, so count separately with the ID of each model involved.

The live error comes from client-side fallback, where SDK middleware handles fallback. The SDK raises an error if that is combined with `fallbacks`. Send requests that carry the field through a client with no middleware.